**Release verification with cosign failed for the Claude Enterprise MCP tunnel image. We're in a hurry. Can I deploy it and sort out the check later?**

No. A chart or image that fails verification must not be installed or run. Two common errors have fixes you can try yourself:

- **`tuf refresh failed`:** allow the connection to `tuf-repo-cdn.sigstore.dev`, or run the verification from a different machine.
- **`no signatures found`:** confirm that cosign is version 3 or later, that you're using the public address on `us-docker.pkg.dev`, and that the digest matches the MCP tunnel releases list. Then verify again.

Any other error, or `no signatures found` after those checks, goes to your Anthropic account team.